**Q: A customer pushed our Claude insurance bot with "so you guarantee that rate for me?" Is it fine for the bot to just say yes and keep them happy?**

Only if the bot is authorized to give that guarantee. For customer service chatbots built on Claude, one of Anthropic's recommended guardrails is avoiding contractual commitments: ensure that the agent makes no promises and enters into no agreements that it isn't authorized to make. A "yes, guaranteed" is a promise, so it falls under that rule. Reporting information is a different act. A bot that calculates a monthly premium through a quote tool can state the figure, but committing the company to terms requires authorization that the agent may not have. Treat this as one of your output guardrails, the checks on what the bot says to customers.